**Picking a LangChain agent format for a Claude RAG agent**

A developer building a retrieval-augmented generation (RAG) agent on Claude with LangChain in Python has to choose how the model writes its tool calls. The Claude Cookbook tutorial of March 14, 2024, "Claude RAG agents with LangChain v1", avoided the format of typical ReAct agents, stating that Anthropic models do not support it as well. Working with langchain 0.1.11, langchain-anthropic 0.1.4 and the model `claude-opus-5-5`, it used the agent type that exists primarily for Anthropic models: LangChain's XML agent.